**Q: We layer an egress file on top of the base Compose file and use our own project name. What must I export before restarting after a full disk?**

For self-hosted Claude Managed Agents on Docker Compose, set two variables in the terminal that runs the Compose commands. `COMPOSE_FILE` has to name every file that the stack uses, and that includes `docker-compose.yml` itself and any `docker-compose.override.yml`, not only the extra one:

```bash
export COMPOSE_FILE=docker-compose.yml:docker-compose.egress.yml
```

Because your project name is custom, export it as `COMPOSE_PROJECT_NAME` as well. In the same terminal, run `unset ANTHROPIC_BASE_URL ANTHROPIC_API_KEY ANTHROPIC_AUTH_TOKEN` so that Compose doesn't pass those values to the server. Then run `docker compose restart postgres` and `docker compose up -d` from the Compose directory.